**What path goes in `<new-directory>` when swapping Compose stacks?** *Upgrading self-hosted Claude Managed Agents. I'm guessing it's wherever I extracted the archive.*

Close, but it's the full path of the `compose` directory inside the new archive. You use it in two commands. From the old Compose directory, confirm that the new `.env` exists and stop the old stack:

```bash
ls "<new-directory>/.env" && docker compose down
```

Never add `-v` to `docker compose down`, because that option deletes your database. Next, build and start the new stack:

```bash
cd "<new-directory>" && docker compose up --build -d
```

The second command waits until your server is healthy. Run both only after you have an error-free database backup, since the new release migrates the database before it starts the server. A patch release has no migration and can skip the backup.